**Pull request: add a test fixture for Activity Feed pages**

This change adds a one-item response from the Compliance API Activity Feed (`GET https://api.anthropic.com/v1/compliance/activities`) as a fixture for our client.

```json
{
  "data": [
    {
      "id": "activity_01DeFgHjKmNpQrStUvWxYzAb",
      "created_at": "2026-04-10T08:09:10Z",
      "organization_id": "org_01Wv6QeBcDfGhJkLmNpQrSt8",
      "organization_uuid": "abcdef01-2345-6789-abcd-ef0123456789",
      "actor": {
        "type": "user_actor",
        "email_address": "user@example.com",
        "user_id": "user_01TuVwXyZaBcDeFgH2JkLmN4",
        "ip_address": "192.0.2.34",
        "user_agent": "Mozilla/5.0..."
      },
      "type": "claude_chat_created",
      "claude_chat_id": "claude_chat_01CdEfGhJkMnPqRsTuVwXyZa",
      "claude_project_id": "claude_proj_01KGp4eZNug9ri4kE35RSppq"
    }
  ],
  "has_more": true,
  "first_id": "activity_01DeFgHjKmNpQrStUvWxYzAb",
  "last_id": "activity_01DeFgHjKmNpQrStUvWxYzAb"
}
```

**What the fixture pins down.** The envelope has four keys: `data`, `has_more`, `first_id`, and `last_id`. On this single-item page the last two are equal. The chat-creation activity names its organization twice, as `organization_id` and as `organization_uuid`, and its `user_actor` carries an email address, user ID, IP address, and user agent.

**Tests that use it.**

1. Served in reply to `?limit=2`, the fixture is a short page with `has_more` set to `true`. The client must fetch again, because only `has_more: false` ends paging.
2. The follow-up request keeps `limit=2` and sends `last_id` as `after_id`, which reaches older activities.
3. Moving back a page sends `first_id` as `before_id` and drops `after_id`, since a request may set just one of the two.

**Deliberately not tested.** Nothing asserts on the `activity_` prefix of the cursors. Cursors and page tokens are opaque, their format can change, and code that parses them will break without notice.